A machine learning researcher is told by Claude Code that "Remote Control is only available when using Claude via api.anthropic.com" and that `CLAUDE_CODE_USE_BEDROCK` is set. She checks her shell, finds no such variable, and is stuck.

The usual fix is to unset the variable the message names, such as `CLAUDE_CODE_USE_BEDROCK` or `ANTHROPIC_BASE_URL`, and restart the session:

```bash
unset CLAUDE_CODE_USE_BEDROCK
claude
```

Her case needs one more look. When the variable isn't set in the shell, the place to check is the `env` key in Claude Code's settings files, which applies environment variables to every session.

If she prefers to leave her Amazon Bedrock setup alone, she can start Remote Control from a different session, one that talks to the Anthropic API directly.